**I have `autoSubmit` turned on for voice, so dictation should send by itself everywhere in Claude Code, including shell mode, right?**

Not in shell mode. When Claude Code is in shell mode, voice dictation places the transcript in the input and then waits until you press `Enter`. That holds in both situations that normally send a prompt without `Enter`:

- Tap mode, where the second tap otherwise submits a transcript of three or more words.
- The `autoSubmit` setting, set as `"autoSubmit": true` in the `voice` settings object, which otherwise sends a transcript of at least three words when you release the key in hold mode.

Waiting for `Enter` in shell mode requires Claude Code v2.1.333 or later, so check your version if you are relying on it.